Copying fresh cost and token figures into a report prompt each week has worn on Dev, a site reliability engineer. His Claude Code metrics already sit in Prometheus, the metrics store his team set up, so he wants a script to pull them.

The Claude Code ROI guide (anthropics/claude-code-monitoring-guide) includes an example script, `fetch-claude-metrics.sh`, that automates report generation with live data. It queries Prometheus with `curl -s` at `http://localhost:9090/api/v1/query?query=...` and pipes the reply to `jq`:

```bash
TOTAL_COST=$(curl -s "http://localhost:9090/api/v1/query?query=sum(claude_code_cost_usage_USD_total)" | jq -r '.data.result[0].value[1] // "0"')
```

The filter `.data.result[0].value[1] // "0"` extracts the value and falls back to 0 when there is none. The script fills `INPUT_TOKENS` and `OUTPUT_TOKENS` the same way, then inserts the values into a `claude -p` prompt, for example as `\"total_cost\": $TOTAL_COST`. That prompt asks Claude to use the Linear MCP and produce a productivity report.